**Walking through the reference flow for an iOS Zoom meeting app**

An iOS architecture guide in the Meeting SDK skill of the Zoom plugin, a partner-built Claude plugin in Anthropic's knowledge-work-plugins repository, gives a reference flow for apps that use the Zoom Meeting SDK. The flow has four stages in a fixed order, and each stage is paired with one concern.

1. **iOS UI.** The flow starts at the app's interface. The concern attached to this stage is user intents.
2. **Meeting Coordinator.** From the UI, the flow moves to the coordinator, which is paired with a local state store.
3. **Backend Sign Service.** The coordinator leads to this service, and its concern is role/token policy.
4. **Meeting SDK.** The flow ends at the SDK, which is paired with SDK delegates/events. A delegate is an object that receives callbacks.

The order places the Backend Sign Service third, between the Meeting Coordinator and the Meeting SDK. Local state therefore appears one stage earlier than role/token policy, and SDK delegates and events appear one stage later.

State and delegates also appear in the same guide's layer model. There, the meeting orchestration layer is made of a state machine, meaning a component that moves between defined states, plus delegate fan-out, meaning the passing of delegate callbacks on to several recipients. A developer reading the guide meets both ideas twice: state as the local state store in the flow and as the state machine in the orchestration layer, and delegates as SDK delegates/events in the flow and as delegate fan-out in that layer.